**A custom `ssh.bat`, `ssh.cmd`, or `ssh.ps1` is ignored on Windows**

Windows users who relied on a script wrapper named `ssh` found that Claude Desktop's Code sessions stopped running it, whether it was a batch file (`.bat` or `.cmd`) or a PowerShell script (`.ps1`). The only program accepted was `ssh.exe`, and it had to be located on `PATH`. This followed from the SSH change for Windows in Claude Desktop v2.37337.1, dated 2026-10-13.